A follow-up email can be prepared for a business owner without going out. In one sample, the message is displayed as a draft and left unsent, with a bracketed gap for the owner's name and another for availability, which the owner adds after booking a time. This handling appears in the happy-path example for lead-triage, a skill within Anthropic's Small Business plugin.